**We're a polyglot shop (Go, Java, some PHP, shell scripts). What's the create-agent call for Claude Managed Agents in each?**

All of these create an agent, the stored definition that holds the model, system prompt, and tools in Claude Managed Agents (beta):

| Language or tool | Call |
| --- | --- |
| Python | `client.beta.agents.create(...)` |
| Go | `client.Beta.Agents.New(...)` |
| C# | `client.Beta.Agents.Create(...)` |
| Java, Rust | `client.beta().agents().create(...)` |
| PHP | `$client->beta->agents->create(...)` |
| CLI | `ant beta:agents create` |
| curl | `POST /v1/agents` |

Go is the one to watch, because its method is named `New` where C# uses `Create`. Java and Rust chain method calls with parentheses at each step. Whichever you use, make the call once: the server persists and versions the agent, and many sessions can reuse it.